A library's reading-recommendation bot retries failed calls three times and then gives up. Lately some turns fail with status `400`. The bot lets Anthropic hold the conversation between turns, and the vendor's Claude API organization has zero data retention (ZDR).

The error is `thread_unsupported_request`. It means that the request to `/v1/messages` included `thread`, the field for message threads, and that the API blocked it. Message threads are not ZDR eligible, and under both Legacy ZDR and Enterprise Frontier Safeguards (EFS) ZDR, which is in beta, the API blocks some requests that carry `thread`.

The fix is to change the request: drop `thread` and send the full conversation. For that to be possible, the bot needs its own copy of every turn. Standard Messages API calls without `thread` are eligible for both forms of ZDR.